# Briefing: Cox Communications as a Claude Customer

**Company.** Cox Communications is family-owned and ranks as the third-largest cable provider in the United States. Its fiber-powered network reaches roughly 12 million homes and businesses and serves six million customers. Anthropic's customer Q&A on Cox, dated June 25, 2026, describes it as the largest privately-held telecom company in the US and names Accenture and AWS as partners.

**Standard route to a model.** Eric Pace, Head of AI, said the default guidance for Cox teams is that anyone using a large language model (LLM) in the cloud should use Anthropic through Amazon Bedrock, unless a specific reason justifies deviating.

**Systems in production.** Cox built several multi-agent systems for its business-to-business (B2B) marketing and sales funnel, and all of them are backed by Claude through Bedrock. They cover lead validation and enrichment, campaign creation and brief execution, and seller enablement. At the time of the Q&A, Pace said they were running in production and starting to scale.

**Employee use of Claude Code.** Pace said the company was on its way to 2,500 Claude Code users, with the number still climbing. More than half of those users were outside engineering, and he described them as business people building their own agents.

**Reported return.** President Mark Greatrex said Cox achieved a 7x return on investment (ROI) on its first year of AI investment. He added that the company had held its pace of AI investment even while much of its other discretionary development was trimmed. In his words, "The belief in AI has remained because of the results."